An operations analyst notices something odd on his dashboard. The company's agent has been saving notes all week, yet the last-changed date on the container holding them hasn't moved. He suspects the saves are failing.

The date is behaving as documented. In the Anthropic Terraform provider's `anthropic_beta_memory_store` data source, `updated_at` is an RFC 3339 timestamp for when the memory store, a named container for agent memories, was last changed. It updates when the store's `name`, `description` or `metadata` is changed, and also when the store is archived. Changes to the store's memories don't update it.

A week of memory writes therefore leaves `updated_at` where it was, and the unchanged date says nothing about whether the saves worked. The analyst relabels the dashboard column to show that it tracks edits to those three fields and archiving.